The Claude Security plugin's patch review brief, used in Claude Code, fixes the format of the last lines of the reviewer's reply. Each concrete attack path that the reviewer finds gets one numbered line, and a count comes last:

```
1 | <kind> | <the request and the code it reaches>
PATHS: <how many>
```

The `<kind>` field is a single word classifying the path. A route that the reviewer found closed is not an attack path under the brief, so it gets no numbered line.